**Q: Hey, I'm wiring up signed JWTs for our Claude sign-in server and the issuer we use isn't in the dropdown yet. How do I get it there, and will any provider qualify?**

In the beta of signing in with Claude, the **Identity provider** on the app's **Client authentication** tab is the issuer that signs your back end's tokens. To add yours, click **Register a new issuer**, fill it in, and click **Register**. Workload Identity Federation is the other way to add one.

AWS, Google Cloud, and Kubernetes are typical issuers. A different OpenID Connect (OIDC) provider can act as a federation issuer on one condition: it must let you set the JWT's audience. Your client assertions have to carry an exact `aud` value, the **Expected audience** that the tab displays.